An engineering analytics lead worries that an AI coding tool inflates output with code that gets thrown away a month later. Deepgram, a speech-model startup, tested that with an internal cohort analysis. It grouped developers by how much they used Claude and tracked how often their code was later replaced; code that stayed in the codebase counted as durable. By Deepgram's measure, regular and power Claude users produced durable code at roughly 4–10x the rate of non-users. The same analysis carried a warning: the heaviest use drove about 9x higher churn. Deepgram responded by setting test-coverage standards for Claude-generated code higher, not lower. The figures come from the company's own study, as reported in Anthropic's case study.